**Beta status of reporting by project and project tag**

Reporting by project and project tag in the Usage and Cost Analytics API is in beta, and its beta header is `analytics-usage-cost-2026-08-24`. The feature lets a request group or filter usage and cost by project or by a project tag. Troubleshooting it through an SDK or the `ant` CLI begins with one step: confirm that the installed version is the latest, and only then look into specific errors or odd rows.